**Q: I tried adding our team's marketplace in Claude Code with the full URL from our GitHub Enterprise Server, and it got blocked with a policy error. Did I get the URL wrong?**

A policy block on `/plugin marketplace add` means your organization has restricted which marketplace sources developers can add. Ask your admin to add a `hostPattern` entry for your GitHub Enterprise Server (GHES) hostname in managed settings, the organization-wide policy configuration. The entry goes in `strictKnownMarketplaces`:

```json
{
  "strictKnownMarketplaces": [
    {
      "source": "hostPattern",
      "hostPattern": "^github\\.example\\.com$"
    }
  ]
}
```

With your real hostname in the pattern, this allows all plugin marketplaces from that GHES instance. The admin adds it to `managed-settings.json` or an equivalent MDM policy. GHES support in Claude Code is available for Team and Enterprise plans.